`/eval-builder` starts a code review eval in Claude Code. Open Claude Code in your terminal at the repository root and enter the command at the prompt:

```text
/eval-builder
```

Claude then guides you through four stages: building a test set of past pull requests, running an eval of `/code-review` on them, growing the set, and tuning `REVIEW.md`. On later runs of the command, Claude reuses the set you saved. The command is in public beta.